**The capability map in anthropics/oncall-kit**

The GitHub repository anthropics/oncall-kit includes a directory, `examples/run1-webshop`, that holds a complete setup run and the artifacts its phases produced. Everything in it is fictional: the web shop is made up, and so is its on-call channel, `#checkout-oncall`. The choice of a payments and checkout on-call is deliberate. The example avoids CI in order to show that the kit discovers a team's own failure classes and does not assume the ones that CI has.

The run begins with Phase 0, called Discover, and the output of that phase is a file named `STACK.md`. The file is a capability → connection map. A capability is a kind of information or access that on-call work draws on, and the map records which connection or channel supplies it. The example file was written at the Phase 0 gate, and its header gives the generation date, the channel and the name of what probed the connections:

```
Generated: 2026-06-02 · Channel: #checkout-oncall · Probed by: oncall-setup
```

Seven capabilities are mapped for the fictional shop. Four are bound to connections: `metrics` to Grafana, `logs` to CloudWatch Logs, `pager` to Opsgenie and `code` to GitHub. The other three are bound to channels. `alert-channels` points to #payments-alerts and #checkout-oncall, `deploys` points to the #releases channel, where a release bot posts the start and finish for each service, and `incidents` points to threads in #checkout-oncall, where humans declare an incident with a "🔴 INC:" thread.